**Sorting Managed Agents session events into handlers. Is there a naming pattern for the workflow ones, or do I need to memorise a list?**

There is a pattern. In Claude Managed Agents (beta, header `managed-agents-2026-04-01`), a dynamic workflow run is one execution of a workflow that the session's agent starts, and every event about such a run begins with `workflow_run.`. After the prefix, the seven names divide into four families:

- Creation: `workflow_run.created`
- Status: `workflow_run.status_running`, `workflow_run.status_idle`, `workflow_run.status_ended`
- Errors: `workflow_run.error`
- Phases: `workflow_run.phase_started`, `workflow_run.phase_ended`

One handler per family is a reasonable layout. The events appear on the primary thread's stream and are also returned when you list the session's events. They have no webhooks.